**A Claude Code session that will not start after a folder was picked**

When a picked folder keeps a Claude Code session from starting, read the error text first, since any fix named there is the one to apply. With no fix given, the fallback is to begin a new session and skip choosing a subfolder. The failure is recognizable in two forms: a session title that opens with `Couldn't start —` and refers to a picked folder, or the message `Didn't start session <id>` with `(its folder was picked on claude.ai)` after it.